When instrument output is mapped to the Allotrope Simple Model (ASM), a number derived from other measurements in the same analysis needs a different home from a direct reading. The Bio-Research plugin (anthropics/knowledge-work-plugins repository) settles this in the field classification guide of its instrument-data-to-allotrope skill. Such a number should, wherever possible, carry a `calculation-description` explaining the computation, and the document that receives it is `calculated-data-aggregate-document`.